# Incident review: a background summarizer that broke kept thinking

**Context.** A coding assistant on Claude Fable 5.1 sends thinking blocks back to the Claude API on every turn. That model has preserved thinking: it runs a prefix check that compares each returned thinking block with the conversation that produced it.

**What happened.** The team added its own summarizer, which condensed old messages in the background while the chat continued. Two turns arrived during summarization. The app then swapped in the summary and resent those two turns with their thinking. That thinking failed the prefix check, because the homemade summary had replaced the messages it came after.

**Scope.** The failure occurs wherever the prefix check runs, whether or not on-demand compaction is involved. The team audited its code for all four patterns that cause it:

- turns retained after a summary written by application code
- turns Claude produced while application code summarized in the background
- turns retained by pausing after compaction at a token threshold
- turns that come after a cut

**Mitigations considered.** The first was to delete the `thinking` and `redacted_thinking` blocks from the affected turns and keep every other block. The second was to set `thinking.block_binding.prefix_mismatch_behavior` to `"drop_block"`, which has to be repeated on each request that contains those turns and needs the `thinking-binding-controls-2026-08-01` beta header. Both leave Claude Fable 5.1 reading the turns without that thinking, and both can raise output tokens. The team shipped the first.

**Lasting fix.** To preserve the thinking, the API has to write the summary. The team is moving to Claude API compaction (beta, header `compact-2026-09-04`), since the prefix check accepts an API-written summary. The other conditions still apply: compaction runs on a model with preserved thinking, kept turns go back unchanged directly after the block, and `system` and `tools` stay the same.